Back from two weeks of leave, a sales lead at a design agency wants to know where things stand: which prospects came in, what the recent efforts produced, and what needs her decision. She also suspects one running process should stop for now. With the Revnu connector, Claude can read her account with Revnu, the AI growth agent her agency uses. Claude can browse leads, pipeline and results, and it can see what is waiting for her review. For existing workflows, Claude can do three things: list them, pause them or delete them. She can therefore ask Claude to catch her up, have it list the workflows, and then have it pause the one she doubts or delete it outright.